Page2AI, the Claude marketplace plugin that converts public web page URLs into clean Markdown for LLM context, relies on a hosted server to retrieve pages. That server is the Page2AI server at page2ai.igorsaevets.com. Because it does the fetching, the plugin installs nothing on the user's computer.